To keep a scheduled security scan in GitHub Actions from failing on findings, set `scheduled_fail_on: never`. To change its effort, set `scan_effort` to `low` or `high` in place of the default `medium`. The sample also shows `allowed_bots: github-merge-queue[bot]` as an option. These inputs join `anthropic_api_key` and `model: opus` on the second step, which follows `actions/checkout@v5` configured with `fetch-depth: 0` and `persist-credentials: false`. That second step is the Claude Security action, `anthropics/claude-plugins-official/plugins/claude-security`.